**Q: Want Claude to build and use Skills. Any setting I need first?**

Yes, one. In Claude, open Settings > Capabilities > Skills and make sure code execution and file creation is turned on. That setting gives Claude the ability both to create Skills and to use them. A Skill is a reusable package made of a main instruction file and supporting reference files, such as a design skill that raises the quality of presentations and dashboards. Check the setting before you ask Claude to write a new Skill, and leave it on afterward, since Claude also needs it to use the Skills in your library.